**The `/claude-api` skill's two cost guides**

The `/claude-api` skill includes a cost-optimization checklist and a cost-hillclimb guide, both aimed at reducing what a Claude app costs. The checklist is meant for situations with no eval. The cost-hillclimb guide is the one that applies inside an eval hillclimb, the loop of editing an app and re-scoring it on a fixed eval, and it should be read before rounds are planned when cost reduction is the goal.